What can a Linear mention make the agent do? For the Linear × Claude Managed Agents quickstart, the README raises the matter under "Before you expose it" and sends the reader to a passage called "Issue text is untrusted input". That passage sits alongside the project's debugging notes, setup checklist, gotchas and mental model, all collected in `skill.md`.